Setting up Anthropic's verifier for the beta Access Transparency transparency log takes a Go toolchain at version 1.27 or later and a Compliance Access Key. The install step is one command:

```bash
go install github.com/anthropics/axt-verify/cmd/axt-verify@latest
```

If you go looking for a command-line option or a credentials file to hold the key, there is none. `axt-verify` takes the key from the process environment, so whatever launches it must set `ANTHROPIC_COMPLIANCE_ACCESS_KEY` first.